To find a way into the 1003 captured pages of the Zoom Meeting SDK Android API reference, a reader can begin at `index.md`, `annotated.md`, `classes.md`, `files.md` or `hierarchy.md`. Further entry points are `functions.md` together with `functions_*`, then `functions_func_*` and `functions_vars_*`. These are the key API entry pages set out in the Android Reference Map, part of the Zoom plugin, a partner-built Claude plugin for Zoom integrations in the anthropics/knowledge-work-plugins GitHub repository.